**Q: Does Claude's Portfolio rebalance review skill only look at drift?**

A: No, it covers more than drift. Portfolio rebalance review, one of the skills in Anthropic's Claude for Financial Advisors plugin, flags both drift and concentrated positions, measured against a client's target allocation. It then creates a first-draft explanation that the advisor would otherwise write from scratch. The explanation is a draft for the advisor to work from, and Anthropic states that investment recommendations and client communications in Claude for Financial Advisors remain subject to human review and approval.